The last flyer a gym manager ordered came back with the phone number jammed against the edge and the logo sitting on top of a headline. He is about to ask Claude for a new flyer and wants to avoid several rounds of fixes.

The remedy is to put audit instructions, meaning explicit layout checks, into the initial prompt instead of saving them for a correction round. Along with the flyer's details and his uploaded brand guidelines, he includes:

```
Make sure no elements overlap, nothing extends past the bleed area, all text stays within safe margins, and the QR code has clear space around it.
```

A line like this prompts Claude to review its work thoroughly on the first attempt, which reduces the need for revisions.